**Q: Claude Desktop on my Windows PC sometimes says "Claude could not start", and some mornings it just isn't running after I log in. What's going on?**

Both symptoms can have the same cause. In v5.1231.0 (2026-11-10), Claude Desktop on Windows was changed so that it can stop at launch when another program keeps using a file that Claude needs. In that case it shows the message "Claude could not start". The exception is when Windows starts Claude at sign-in: it then stops with no message at all, which would explain the mornings when it's missing. To fix it, close other programs or restart the computer, then open Claude again.